Reading an agent's context window from top to bottom, you first find the core system prompt, followed by brief snippets for every Skill the agent has, for example `docx`, `nda-review` and `xlsx`. Further down, after a user message, there may be a Bash tool use such as `cat /mnt/skills/pdf/SKILL.md` and then a tool result holding that file's text. For `claude-sonnet-5-5` and the other models that support Agent Skills, this read of `SKILL.md` is what it means to "trigger" a Skill.